The `k12-lesson-differentiation` skill in Claude for Teachers controls the wording Claude uses while working, because the teacher reads every line, including text beside tool calls. Between tool calls Claude is to say nothing or to use teacher language, naming the differentiation plan and the three tier documents. Tool names, file names, "JSON", "artboards" and "rendering" are ruled out. "Word document" is allowed only on the Word path; elsewhere Claude says "your documents" or "pages". An error is reported as the documents not being made, never as a script or JSON failing.